Tomás, a data analyst at a company on Claude Enterprise, can't add a reporting workflow of his own to Claude, although his desk neighbor can. The help desk has two things to check.

First is the organization setting "User-created skills", in the "Policy" tab of Organization settings > Plugins & skills. It is the main switch for skills, the packaged workflows Claude uses. When it's off, users can't create or upload their own skills regardless of role, though Owners can still provision skills for the organization.

Second is his role. When the organization setting is on, Enterprise plan users on custom roles still need the "Create skills" capability on their role. If his neighbor is an ordinary user who can create skills, the switch is on, and the help desk should look at whether Tomás's custom role includes that capability.